One status, `idle`, covers several situations in a Claude Managed Agents session. The agent may be waiting for a `user.message` before it continues, it may be blocked until a `user.tool_confirmation` or a `user.custom_tool_result` arrives, or it may be paused because the session's budget cap was reached. The status value is identical in each case. More information about why the agent stopped working comes in the attached `stop_reason`.